**Is there a special runner constructor for MCP tools in Go?**

*My MCP server's tools are all converted and sitting in a slice. Last step?*

Use the ordinary constructor. After `mcp.NewBetaTool` has converted them, MCP tools are plain `anthropic.BetaTool` values, and the beta tool runner in Anthropic's Go SDK accepts a `[]anthropic.BetaTool`:

```go
runner := client.Beta.Messages.NewToolRunner(tools, anthropic.BetaToolRunnerParams{BetaMessageNewParams: params, MaxIterations: 5})
```

In that line, `tools` is your slice and `params` is an `anthropic.BetaMessageNewParams` carrying `Model` (for example `"claude-opus-5-6"`), `MaxTokens` and `Messages`. The `MaxIterations` setting sits beside it in `BetaToolRunnerParams`. From there you can call `runner.RunToCompletion(context.Background())` for a one-shot run. The MCP session the tools came from must remain open until the runner finishes.